**Getting extra scopes mid-session in the MCP Inspector**

A token in the MCP Inspector can be valid yet lack a scope that one particular request requires. Instead of asking only for the missing scopes, the Inspector requests the held scopes and the required scopes together as a union, so nothing the previous token allowed is lost and the new permissions are added. It does this without dropping the connection to the MCP server. The name for this mid-session process is step-up authorization.